**`model` and `fallbacks` when resuming a paused turn**

`model` and `fallbacks` stay the same in a request that resumes a paused turn, if the turn uses server-side fallback with Resumable Messages (Claude API, beta header `resumption-2026-10-08`). The model that paused is the one that continues the turn. That is true even if the pause came from the fallback model, so `model` is not changed to the fallback model's name.